**Q: I assumed the `ant` CLI only works if I paste an API key somewhere. Do I really have to create a key before I can try it?**

No, an API key is only one of the options. `ant`, the official Claude Platform CLI, can log in with your Claude Console account directly:

```sh
ant auth login
```

The alternative is to take an API key from the Claude Console and set it in the `ANTHROPIC_API_KEY` environment variable:

```sh
export ANTHROPIC_API_KEY=...
```

Either method authenticates the CLI, and you don't need both. After logging in or setting the variable, you can run commands such as `ant models list` or send a first message with `ant messages create`.